The `failed` status in SEP-1686, the Model Context Protocol Tasks proposal created 2025-10-20 (experimental tasks in the `2025-11-25` specification), is where a task moves when its underlying request fails during execution. The `tasks/get` response is then a normal JSON-RPC `result`, and it SHOULD include an `error` string describing the failure. Requests with their own error semantics, like `tools/call` with `isError: true`, should reach `completed` instead.

```json
{
  "jsonrpc": "2.0",
  "id": 4,
  "result": {
    "taskId": "786512e2-9e0d-44bd-8f29-789f320fe840",
    "status": "failed",
    "keepAlive": 30000,
    "error": "Tool execution failed: API rate limit exceeded"
  }
}
```